**An older setup file and a quoting job**

An estimator at a fabrication shop needs a quote today. The shop's plant setup was written some time ago, in an earlier format, and he worries that running the quoting skill will rewrite everything the quality and maintenance teams had entered.

The Claude for Manufacturing plugin keeps that setup in a config profile, a Markdown block headed `## Plant context` that every skill reads by heading match. Its `Profile version` field rises only when the profile's schema changes. The config profile contract, in the onboarding skill's `config-profile.md`, states what happens when a skill meets an earlier one: "A skill reading an older version fills only the fields it needs and leaves the rest alone."

So a skill such as `quote-build` fills in just the fields its own run requires. Entries it has no use for are left as they were.